The condition R ≥ ESC_ROUND in state.md, which holds when a wave of workers ran in round ESC_ROUND or a later one, decides which worker type handles the closing stage of a run. When it holds, extra-query waves, the commit wave and the r3_verify check of the draft proof all go to `math-proof-worker-deep`. When it does not, they go to `math-proof-worker`. That closing stage is called the proof tail, and the rule belongs to `/math-proof:siege`, a skill of the math-proof plugin for Claude Code.